Devon produces a weekly podcast and keeps going back and forth about AI. Some days he thinks about the creative worth of an episode, and other days about simply getting it made. He is taking the Claude Academy course "AI Fluency for creative work" and wants to know which part to look at for those two angles.

The section to open is "The Creative Lenses", which comes right after the Introduction. It has exactly two lessons: "The creative value lens" first, then "The production lens". The titles line up with the two sides Devon keeps weighing, creative value and production. Once he has taken both lessons, the course continues with the section called "The AI Fluency Framework".